**Q: I've written plenty of protocols and the adverse event chapter is usually the longest slog. How much of it does the clinical-trial-protocol skill produce, and can Claude skip subsections?**

Skipping is not allowed. In the clinical-trial-protocol skill of Anthropic's healthcare plugin (anthropics/healthcare), the Step 4 subskill tells Claude to write protocol Section 8.3, Adverse Events and Serious Adverse Events, at about 300 lines. The instruction reads: "CRITICAL: Generate ALL subsections 8.3.1-8.3.9 with complete regulatory definitions." Those subsections begin with the definitions of an adverse event (8.3.1) and a serious adverse event (8.3.2), then classification (8.3.3) and the time period and frequency for assessment and follow-up (8.3.4). The skill's README notes that generated protocols do not substitute for biostatistician review, FDA Pre-Submission meetings or legal review.